One or two is the number of user profiles each end customer needs in a certain kind of Enterprise Frontier Safeguards (EFS) offering. Take a business with two end customers, meaning its own customers. The first doesn't serve Claude onward and needs a single profile. The second serves Claude to customers of its own and needs two. This per-customer count is the rule for offerings classified as promptable.